A freelance developer is making a desktop front end for an agent on the Claude TypeScript Agent SDK. When the agent switches to planning, she wants to display the plan, so her code looks for a list of steps in the result of that switch. The panel stays empty every time.

The switch is made by the `EnterPlanMode` tool, and its output is only a confirmation that plan mode was entered:

```typescript
type EnterPlanModeOutput = {
  message: string;
};
```

`message` is the single field, so this result contains no steps, file path or status flag. She can use it to turn on a "planning" badge and show the `message` text. The plan state comes from a different tool, `ExitPlanMode`, whose output after exiting plan mode includes a `plan` field of type `string | null`.